**Adding and enumerating memory stores in the Claude API beta**

Making a new memory store (the container resource for memories) in the Claude API beta takes a POST request to the collection path, which contains no identifier:

```
POST /anthropic/v1/memory_stores
```

Seeing which stores exist takes a GET request to that identical path:

```
GET /anthropic/v1/memory_stores
```

In the beta reference, the first call is titled Create a Memory Store and the second is titled List Memory Stores.